To explain to a member why an attachment on claude.ai was rejected, an organization has two pieces of text under Inference hooks file checks (Claude Enterprise beta), usually shown in sequence. Neither one is certain to appear, since older app versions and some screens can fall back to a general error or show nothing, and the typed message might stay unsendable until the refused file is removed. The second piece is the custom blocked prompt message; the first is the AI security server's `deny_reason`.